A gym chain's membership assistant must never issue a credit above a set amount. Marcus, who owns that part of the agent, asks whether writing the cap into the agent's instructions is enough, and whether it needs to appear there at all if the code already blocks it.

The skill template in Anthropic's single agent loop kit (repository anthropics/single-agent-loop-kit) treats these as separate jobs. A skill is a set of instructions that the main agent loads on demand, and its "Rules and why" section pairs every rule with the reason for it. Hard limits are enforced in the tools. They are also listed in the skill, so that the agent can explain an outcome to the user.

Marcus therefore puts the cap in the credit tool and adds a bullet under "Rules and why" that states the cap and its reason. When a member's request is refused, the agent has the explanation at hand.